A solo engineer at a podcast network plans a move from Google's cloud to Amazon's in spare hours between on-call duties. He gets halfway through on Tuesday and cannot return until the following week, and he does not want to start over.

The Migration to AWS plugin, listed in the Claude plugin marketplace on claude.com, tracks progress across sessions. According to its listing, it does this in timestamped migration directories, so a user can resume where they left off. Its workflow for moving from Google Cloud Platform (GCP) to Amazon Web Services (AWS) runs through five phases: Discover, Clarify, Design, Estimate and Execute. If the engineer stopped on Tuesday after answering the Clarify questionnaire, the tracked progress lets him pick the migration up again in a later session instead of repeating the earlier work.